**Listing every office subnet for completeness**

Samir, a thorough network administrator, is declaring which address ranges Claude Code should trust for the company's sign-in server. He adds the company's public block, and he is about to add the branch offices' `10.0.0.0/8` range too.

He should leave the private range out. The `gatewayInternalNetworks` managed setting (Claude Code v2.1.268 or later) exists for a Claude apps gateway, the self-hosted sign-in service, on public IPv4 space the organization owns. No listed block may overlap private address space:

- `10.0.0.0/8`
- `172.16.0.0/12`
- `192.168.0.0/16`
- `127.0.0.0/8`
- `169.254.0.0/16`
- `100.64.0.0/10`

`/login` already accepts a gateway in those ranges without the key. Adding one breaks a validation rule, and Claude Code then refuses new gateway sign-ins on that machine. Samir lists only the public block.